The leaked-credential response is the procedure to follow when the connect token of a Claude Enterprise MCP tunnel has leaked. It takes the place of the routine replacement, in which an Owner creates a new token and leaves the old one active while each install of the tunnel stack switches over. The tunnel's status doesn't create an exception: a research preview tunnel with a leaked token also goes through the leaked-credential response.